Searching the codebase of a solar-panel quoting assistant for an error flag turns up nothing, yet requests that report on slow roof measurements keep getting rejected with `` `status` and `is_error` cannot be sent together ``. The developer adds `status` to each tool answer by hand, after a convenience function from the SDK has produced it.

That function is the place to look. An SDK helper may set `is_error` on the `tool_result` block, and the Messages API returns this 400 error whenever one block holds both fields, even if `is_error` is `false`. The remedy is to construct the `tool_result` block directly, without the helper: keep `status`, the async tools field that takes `"running"`, `"completed"` or `"failed"`, and leave `is_error` off. A measurement that didn't work out is then sent with `status: "failed"` and text that explains what went wrong.